**An environment variable that interferes with cloud review**

Setting an environment variable such as `CLAUDE_CODE_DISABLE_NONESSENTIAL_TRAFFIC` makes Claude Code skip fetching its feature flags. That matters to anyone who wants reviewer agents to check a branch or pull request in a cloud sandbox, because feature-flag fetching is among the requirements for that review. The feature is ultrareview, a research preview invoked as `/code-review ultra`, so the environment is worth checking when it can't be used.